**Questions to settle before adopting Claude Managed Agents**

*What does the product do, and which agents can move to it?*
Claude Managed Agents supplies managed infrastructure in place of the agent loop that a developer would otherwise write by hand. An existing agent can migrate from either of two starting points: a custom loop built on the Messages API, or the Claude Agent SDK.

*Is it generally available?*
No. It is a beta feature, and its beta header is `managed-agents-2026-04-01`.

*Which platforms offer it?*
Four do, all in beta: the Claude API, Amazon Bedrock, Claude Platform on AWS, and Claude Models on Google Cloud (Anthropic managed). Parts of the standard migration guidance don't apply as written on Amazon Bedrock, so Bedrock users should read the Bedrock-specific guidance first.

*Does zero data retention (ZDR) cover it?*
Managed Agents is not eligible for ZDR. The one exception is self-hosted Managed Agents under Legacy ZDR. A session is a stateful resource, and its transcript remains until you delete it.

*Which models can an agent use?*

| Family | Model IDs |
| --- | --- |
| Fable | `claude-fable-5-2`, `claude-fable-5-1`, `claude-fable-5` |
| Mythos | `claude-mythos-5-2`, `claude-mythos-5-1`, `claude-mythos-5`, `claude-mythos-preview` |
| Opus | `claude-opus-5-6`, `claude-opus-5-5`, `claude-opus-5`, `claude-opus-4-8`, `claude-opus-4-7`, `claude-opus-4-6`, `claude-opus-4-5-20251101` |
| Sonnet | `claude-sonnet-5-6`, `claude-sonnet-5-5`, `claude-sonnet-5`, `claude-sonnet-4-6` |
| Haiku | `claude-haiku-5-5`, `claude-haiku-4-5-20251001` |

Two of these IDs end in a date, `claude-opus-4-5-20251101` and `claude-haiku-4-5-20251001`. The other eighteen do not.